**Q: People close the Claude pane in PowerPoint mid-answer all the time. Does our custom OpenTelemetry collector still get that turn?**

Possibly, because delivery in that case is best effort. When the Claude for M365 task pane closes or reloads before the turn ends, the add-in ends the turn's open spans with an error status and sends them, the prompt's span first. There are gaps. Some Office apps close the pane without notifying the add-in, and then nothing is sent. Two spans are not ended and so are not sent: the `agent.subagent_stream` span of a model call that a tool makes, and the `file.upload` span of an upload in progress. Browsers also limit requests sent at close to 64 KB in total, and anything that does not fit is not sent.